A graduate student built a tool that sends long interview transcripts to Claude for summarizing. She has heard that the Claude API can explain why a prompt cache missed, but her requests produce no such explanation, and she wonders whether she has overlooked a step.

The feature is cache diagnostics, which Anthropic has moved out of beta, and it is opt-in. A developer opts in by including the `diagnostics` object on a Messages request. Cache diagnostics compares consecutive requests and finds where the prompt prefix, the beginning of the prompt, diverged, which shows why the cache missed. Adding the object to one request is not the whole setup: she should send it on every turn, with `previous_message_id` set to `null` on the first, since a fingerprint is stored only for requests that include the object.